**Additional redirect referrer hosts (`oauth.additionalRedirectReferrerHosts`)**

**Additional redirect referrer hosts** is an OAuth field on a managed MCP server entry in Claude Desktop. In an MDM or bootstrap configuration, its key is `oauth.additionalRedirectReferrerHosts`. Use it when the identity provider, the OAuth service that signs users in, completes sign-in from a host other than the one in its authorization URL. The sign that you need it is `main.log` naming a rejected referrer host during sign-in. Add that hostname to the field.